**Q: Claude just answered a message in our Slack channel and nobody typed @Claude. Is that a bug?**

That is expected behavior for Claude Tag. In a channel where the app has been added, an @-mention is the way to guarantee a response, but it isn't the only thing that can produce one.

Claude may also respond to a message that doesn't mention it when it judges that a reply is warranted. And once a thread is active, Claude follows the replies in that thread, so a follow-up there doesn't need a fresh tag to be seen. If you need to be certain of an answer, mention `@Claude`; an untagged message gets a reply only at Claude's judgment.